**Who decides what goes in `traceparent` when I use the Anthropic SDK? Is there separate sampling logic inside it?**

Your application's OpenTelemetry setup decides. The Anthropic SDK writes the `traceparent` header with your propagator, the component that puts trace context into outgoing headers, and the header's sampled flag follows your sampler. When that flag is off, the Claude API doesn't emit the request's span or those beneath it.

Check which propagator you have configured. The Claude API reads trace context from the W3C `traceparent` header, so an application using another format, such as B3, must also add the W3C trace context propagator to connect Claude API spans to its own traces.